Marking where data begins and ends in a prompt can usually be done with clear headings, whitespace and explicit wording like "Using the athlete information below...". Anthropic's November 10, 2025 article "Best practices for prompt engineering for 2026" says this works just as well for most use cases, with less overhead, since modern models understand structure better. For older model versions, extremely complex prompts mixing content types, or absolute certainty about content boundaries, the earlier method may still help. That method is XML tags:

```
<athlete_information>
- Height: 6'2"
- Weight: 180 lbs
- Goal: Build muscle
- Dietary restrictions: Vegetarian
</athlete_information>
```